Users of a wedding-budget assistant can click an old message, fix a number and carry on from the bottom of the chat. The app patches that earlier message in place and resends everything else as it was. The developer asks whether Claude can still rely on the reasoning it did after the edited message.

On Claude Platform, that depends on preserved thinking. When Claude reasons before answering, the Messages API response carries thinking blocks, which the app sends back in later requests. Preserved thinking is the name for the checks that decide whether Claude can use those blocks from earlier turns.

Editing history is a known risk: a change to earlier messages, the system prompt or the tools can make later thinking blocks invalid. He should check the edit feature against the preserved thinking rules on safe edits, and always return the blocks themselves unchanged, even empty ones.